A developer has built a research agent that spends hours reading supplier websites and comparing quotes for a procurement team. Each step adds another message to the conversation, and by mid-afternoon the history is close to the most the model can hold. Her stopgap is a script that deletes the oldest messages, and she wants to know what Claude Platform recommends.

The limit she is nearing is the context window: all the text Claude can reference while generating a response, including that response. Any conversation that keeps growing eventually approaches it. For long-running conversations and agentic workflows like hers, server-side compaction is the primary strategy for context management on the Claude API. Before putting more work into the deletion script, she should adopt server-side compaction as the agent's main way of managing a growing history.